**Q: Why does plain `phone:read:list_fax_log` show up for one Zoom Phone fax log endpoint and not the others? Which calls accept it?**

Only "Get extension's fax logs" lists the unsuffixed form. In the granular scopes reference of the Zoom plugin for Claude (anthropics/knowledge-work-plugins), that endpoint has three scopes: `phone:read:list_fax_log`, `phone:read:list_fax_log:admin` and `phone:read:list_fax_log:master`. Two other endpoints share the same resource name but list just the suffixed versions. "Get account's fax logs" and "Get fax log details" each show `phone:read:list_fax_log:admin` and `phone:read:list_fax_log:master`, with no version lacking a suffix. The reference table records this difference without giving a reason for it.